**`ANTHROPIC_BEDROCK_REGION` and `--bedrock-region` in the `ant` CLI**

`ANTHROPIC_BEDROCK_REGION` is an environment variable, and `--bedrock-region` is a flag, for the `ant` command-line tool. With either one set, the latest version of `ant` sends its request to Amazon Bedrock's `bedrock-runtime` endpoint. Settings such as `ANTHROPIC_API_KEY` take precedence over the region and should stay unset. The following command sends one message to Claude Opus 5.6 through `us-west-2`, and requires that you meet the model's data retention requirement.

```bash
ANTHROPIC_BEDROCK_REGION=us-west-2 ant messages create \
  --model global.anthropic.claude-opus-5-6 \
  --max-tokens 1024 \
  --message '{role: user, content: "Hello, world"}'
```